# Older Claude Desktop versions and plugin changes in Claude for Government

When members run different versions of Claude Desktop, both updating and removing plugins on the Claude for Government **Plugins** card (**Settings > Config**) call for some care.

**Updating a plugin package.** Claude for Government matches uploads by the `name` in the manifest, `.claude-plugin/plugin.json`. A matching archive replaces the existing plugin whether its `version` is higher, lower or identical. An unchanged number is still a mistake, because a new `version` on every upload is what lets older Claude Desktop versions pick up the change.

**Updating a standalone skill.** A skill uploaded on its own is delivered inside a plugin that takes the `name` from `SKILL.md`. Here the administrator has no version to set. Uploading the changed file with an unchanged `name` replaces the plugin that holds the skill, and the upload assigns a new version itself.

**Removing a plugin.** The administrator clicks the plugin's remove icon and saves, and Claude for Government stops delivering it. What follows depends on the member's app:

| Claude Desktop version | Result for a member who has the plugin |
|---|---|
| 1.46388.1 or later | The plugin is removed at the next sync of the organization's plugin list |
| Earlier than 1.46388.1 | The plugin stays, hooks included, until the member removes it |

Hooks run automatically on the member's machine at defined points in a session, so members on the earlier versions should be asked to remove a withdrawn plugin themselves.